`disableDeploymentModeChooser` covers the transition while a fleet updates to Claude Desktop 4.16336.0, the first version that supports `deploymentMode`. A profile that gains `3p`, or gains `1p` and sets nothing to connect to, should also set `disableDeploymentModeChooser` to `true` until every device has updated. On a device with a bootstrap server, the key goes in the bootstrap response too. If a profile exported from the in-app configuration window doesn't set it to `true`, the administrator adds the key to the exported file.